**Administrator runbook: enabling file transfers on Claude Team and Enterprise plans**

File transfers with connectors (beta) let Claude send files to apps connected from the connectors directory and save files from them. Both directions start off on Team and Enterprise plans.

**Check eligibility.** Some organizations can't use the feature, including:

- those using HIPAA settings, zero data retention, customer-managed encryption keys, Access Transparency, or an IP allowlist
- those whose default workspace keeps data outside the US
- those set up for FERPA, and Claude for Teachers accounts

An organization that allows inference hooks can't send files.

**Turn it on.** An Owner or Primary Owner opens Organization settings > Connectors. Under File transfers are two settings, File uploads to connectors and File downloads from connectors, and you can enable either or both. Each applies to the whole organization, and connector tools you have blocked remain blocked. For transfers in chats, members also need Chat and Cowork unified, found in Organization settings > Capabilities.

**Tell users.** Ask them to start a new chat or Claude Code session.

**Know what gets recorded.** On Enterprise plans with the Compliance API enabled, files that Claude sends are usually recorded in its activity feed. Files saved from apps may not be recorded.

**Repair a connector that can't receive files.** Remove it, then add it again from the connectors directory. Removal can reset who has access to the connector, so review access once it is back.